A team running a recruiting assistant on Claude Fable 5.1 has listed nine places where their code may alter past turns, and they have one sprint to spend. They need an order of work.

Each such edit can break preserved thinking, the Claude API check that a replayed `thinking` block still matches its conversation. Causes sort into five severity tiers:

| Tier | Meaning |
|---|---|
| 0 | Fine, not an edit |
| 1 | Accidental |
| 2 | Fixable |
| 3 | Recurring |
| 4 | Stop |

Tiers 0-2 are one-time fixes: once applied, the harness stops breaking for that cause. Tiers 3-4 keep costing, because they recur on every conversation that reaches them, so the team measures those before deciding. A tier belongs to the cause and not to a single conversation. The team ranks by tier first, then by reasoning lost within a tier.